The AI Fluency Framework is a set of four interconnected competencies: Delegation, Description, Discernment, and Diligence. Together they make collaboration between humans and AI more effective, efficient, ethical, and safe. The framework is not tied to one model or tool, and it holds regardless of which new AI models or tools emerge. It is the basis of the Claude Academy course "AI Fluency: Framework and foundations."